A computational biologist working on a very large cell atlas hits two snags in one afternoon: training crashes for lack of memory, and on a smaller test set the flow lines on her map come out jittery.

The troubleshooting table in the veloVI RNA velocity reference, part of the scvi-tools skill in Anthropic's bio-research plugin, covers both. It attributes noisy streamlines to too many genes and says to reduce `n_top_genes`. It attributes memory errors to a large dataset and says to reduce `batch_size`. The document's step-by-step workflow sets these values to 2000 and 256:

```python
scv.pp.filter_and_normalize(
    adata,
    min_shared_counts=20,
    n_top_genes=2000
)

vae.train(
    max_epochs=500,
    early_stopping=True,
    batch_size=256
)
```

Here `scv` is scVelo and `vae` is the veloVI model. She lowers the first number to address the noise and the second to address the crash.